**Download files from Claude Skills right after they are created**

A spreadsheet, presentation or PDF that a skill generates through the Claude API may not stay on Anthropic's servers indefinitely, since its lifetime there may be limited. Fetching it immediately is the advice of the Claude Cookbook's Skills notebook (October 2025, Python SDK, Skills beta). Timing is one thing to review alongside two others: whether the `file_id` taken from the response is correct, and whether `files-api-2025-04-14`, the Files API beta flag, appears in `betas`. All three belong to the fix for `Error retrieving file: File not found`.